# Decision guide: can a local session transcript answer this question?

Claude Enterprise organizations fetch the transcript of a local session (one that ran on a user's machine, such as Claude Code in the terminal) from the Compliance API, authenticating with a Compliance Access Key:

```bash
curl --fail-with-body -sS \
  "https://api.anthropic.com/v1/compliance/apps/sessions/local/{session_id}/messages" \
  -H "x-api-key: $ANTHROPIC_COMPLIANCE_ACCESS_KEY" \
  -H "anthropic-version: 2026-10-21"
```

Before building on the result, check that it can hold the answer.

| Question | Answerable? | Reason |
| --- | --- | --- |
| What query went to web search, or what code went to the code execution tool? | Yes | The tool call is returned with the query or code in `input`. |
| What search results or code execution output came back? | No | Non-text items in a tool result become one `[N non-text item(s) not shown]` entry, with the block's `truncated` set to `true`. |
| What was in the thinking blocks? | No | Transcripts never contain them. |
| How were tools defined and MCP servers configured? | No | Neither is part of the transcript. |
| What did the system prompt say? | No | A marker reading `[system prompt content not shown]` replaces it. |
| What did `CLAUDE.md` contain? | Yes | Project instruction files appear as regular user-role content. |
| Which text came from a skill? | Not from any label | Skill content appears if the client sent it as message content, undistinguished from other user text. |

When counting user messages, allow for the system prompt marker. It has the `user` role, a `provenance` of `{"type": "synthetic_marker"}`, and `truncated: true` on its text block. It normally occurs once per session and is absent when a session has no available content.